A key used from a permitted address keeps working for as long as it is valid, because a list of trusted IP ranges puts no time limit on it. That gap exists in IP allowlisting, the beta feature that restricts a Claude organization by network location. For a Claude Platform organization, two options are safer than allowlisting by itself: give keys a short key expiration, or switch to Workload Identity Federation, where short-lived tokens take the place of keys.